A long Claude API conversation may reach a point where the developer wants a different balance between cost and quality than it started with. The setting that expresses this balance is the effort parameter, and Claude Platform documents two ways to change it while a conversation is under way. Before picking a new level, the developer should account for how effort interacts with thinking. Both subjects appear on the page `https://platform.claude.com/docs/en/build-with-claude/effort.md`.